**Postmortem: the agent that had no system prompt**

*What happened.* A deploy job created a Claude Managed Agents agent (a beta resource) with Anthropic's `ant` CLI. The name and model were flags, and a Python script generated the remaining fields, including the system prompt:

```sh
python3 gen.py | ant beta:agents create --name "Support Agent" --model '{id: claude-sonnet-5-6}'
```

The job reported success, yet the new agent contained nothing that `gen.py` had produced.

*Cause.* `ant` looks at stdin a single time and gives it no more than 10 ms. When nothing has shown up in that window, stdin is never read. The script was still working, so `ant` moved on. Process substitution, `ant ... < <(cmd)`, has the same weakness.

*Why no alarm fired.* A missed body usually surfaces as a `Required flag` error, but only if a required field ends up missing. Our flags already covered what the command needed, so `ant` sent the request without the body and printed no warning. A successful response is therefore no evidence that the body was delivered.

*Fix.* The job now finishes generation before `ant` starts, and `&&` keeps `ant` from running if the generator fails:

```sh
body=$(python3 gen.py) && ant beta:agents create \
  --name "Support Agent" --model '{id: claude-sonnet-5-6}' <<<"$body"
```

*Team rule.* A JSON or YAML body reaches `ant` through a heredoc, a here-string (`<<<"$body"`, available in bash and zsh) or `< file`, because each is ready at startup. The here-string form has one limit: the shell can write it to a temp file, so we don't use it when a required field holds a secret.